Closing the feedback loop faster is the reason one startup deliberately puts engineers in front of customers, even though engineers don't naturally gravitate toward customer calls. "The Claude Code guide for startups," dated August 20, 2026, calls this practice "everyone talks with customers" and reports that the same company collects Claude-generated prototypes from everyone, senior technical staff included, in a dedicated Slack channel. That company is Omni, and the explanation about engineers came from co-founder and CTO Chris Merrick.